**A value set by code can still be replaced by a person**

After a deployment job writes a channel's settings through the beta Claude Tag API, anyone able to edit the same setting in Slack or claude.ai can overwrite what the job stored, since the newer edit takes effect. Claude Enterprise organizations that want code to stay in charge of Claude Tag (Claude as a Slack teammate) have a way to cut down on this. The feature is Claude Tag read-only mode, and its reach is most manual changes rather than all of them.